Oracle NetSuite is the worked example throughout the skills of the Claude for Manufacturing plugin. It holds that position because it was the first ERP system the plugin supported. The plugin's other ERP option, Infor M3, is handled by recording its differences from NetSuite in one shared file, `shared/erp-connectors.md`, and the plugin's instruction is to read that file before any M3 pull.